**Opening a `\\wsl.localhost\...` folder in Claude Code Desktop**

A `\\wsl.localhost\...` path refers, from the Windows side, to a folder within a WSL distribution. Claude Code Desktop on Windows accepts such a folder in its normal folder picker and reopens it inside the distribution it belongs to. The result is a WSL session, in which Claude Code, its tools and git execute in that distribution. The distribution has to be WSL 2, as WSL 1 isn't supported.